Granular Tool Control is a feature of the Contentful Remote MCP App, the app that makes Contentful spaces accessible to AI agents. As described in the Claude marketplace listing for Contentful MCP, it lets individual tools be toggled on or off. The toggles can restrict AI clients to read-only content queries, or they can enable write operations for agentic content pipelines.